Starting a Zoom RTMS stream involves both sockets: the trigger arrives on one and the go-ahead leaves on the other. According to the Zoom plugin's RTMS lifecycle guide in anthropics/knowledge-work-plugins, the client listens on the media WebSocket for the media handshake response (`msg_type: 4`) and confirms that its `status_code` is 0. It then switches to the signaling WebSocket to announce that it is ready, passing the `rtms_stream_id`. That announcement is the Client Ready message, `msg_type: 7`:

```javascript
signalingWs.send(JSON.stringify({
  msg_type: 7,                  // Client ready
  rtms_stream_id: streamId
}));
```